One tool is all that appears under the Tools heading for a Claude marketplace plugin devoted to expert knowledge. The tool's exact identifier is:

```
search_library
```

It belongs to Guidepoint, the plugin whose listing promises to embed expert insights in research and decision-making workflows and describes a body of 100,000+ expert interview transcripts from which Claude pulls excerpts.